**Q: Which headers does the file upload call on the Claude API recognise, and are any of them mandatory?**

The Upload File endpoint (`POST /v1/files`, part of the beta Files methods) lists three headers, and each one is marked optional:

- `anthropic-version`, a string such as `2026-10-21`
- `anthropic-beta`, an array of AnthropicBeta values
- `anthropic-workspace-id`, a string

Those three sit alongside the headers that carry your credentials and the body format. The example request against `api.anthropic.com` sends `Content-Type: multipart/form-data`, `anthropic-version: 2026-10-21` and an `Authorization: Bearer` header. The Claude Platform on AWS example adds `anthropic-workspace-id` as well.